**Q: I'm new to MCP. I filled a cart in one chat, opened a new chat the next morning, and the assistant couldn't see the cart at all. Why would that happen, and can a server avoid it?**

If the server kept the cart in the Model Context Protocol session, that result is expected. SEP-2567 (created 2026-03-11) notes that session state is not addressable from outside the session that created it, so a cart made in one chat is invisible to another chat. The session model provides nothing to refer to the cart by.

A server avoids this by giving the cart an explicit identifier such as `basket_id`. That ID can be passed on to resume work in a new conversation, to hand work off to a different agent, or to share state with a colleague.